Starting a self-hosted worker inside a cloud sandbox, redeeming a fallback credit from code in that sandbox, and authenticating there with another Claude organization's key or token look like unrelated tasks. They share a risk when the sandbox uses `limited` networking and its code can reach `api.anthropic.com`: the Claude API rejects some calls from such sandboxes. In Claude Managed Agents (beta), each of the three is a situation affected by the Claude API restrictions on limited sandboxes.